**A caution banner or a block on an uploaded skill**

A user in a Claude Enterprise organization who meets a caution banner on a skill or plugin is looking at an item that may carry risk; acknowledging the banner lets them keep using it. A blocked item is different: malicious content was found, so it is unusable. A normal installation means the item passed. These are the three results of **Skill and plugin security scanning**, seen when that setting is on.